Getting a campaign brief agreed took a brand marketer most of a week, with drafts bouncing between people who each added missing background.

Asana's Campaign Brief Writer, one of the Asana AI Teammates built on Claude, targets this step. As Arnab Bose, Chief Product Officer at Asana, described it in Anthropic's Q&A, the marketer creates a request stating the objective and the target audience. The AI Teammate picks up the request, pulls relevant context and drafts a structured brief for the team to review. Bose said that what used to take days of back-and-forth becomes a fifteen-minute review cycle. The team still reviews the draft, and the Teammate works inside the project structure, permissions and workflows the team already uses.